**Q: I've got a company whose earnings swing up and down with the economy. What does the DCF skill in Anthropic's financial-services repo recommend for a business like that?**

That is a cyclical company, and it is one of the common variations covered by the dcf-model skill in Anthropic's anthropics/financial-services GitHub repository, which builds discounted cash flow (DCF) valuation models. The skill makes four recommendations. Model the business through the economic cycle. Normalize margins at mid-cycle. Consider both trough and peak scenarios, meaning the low and high points of the cycle. Finally, adjust beta for cyclicality; beta is one of the inputs to the cost of equity calculation on the model's weighted average cost of capital (WACC) sheet.